**Is there a signup button somewhere for self-hosted Claude Managed Agents? I can't find one.**

Access to self-hosted Claude Managed Agents is by request, and the request goes through your Anthropic account team. Contact them and ask for it.

Before you do, check whether a Claude Console organization you belong to has been granted access already. If it has, sign in to the Claude Console at https://platform.claude.com, switch to that organization, and reload the page you were trying to view. If none of your organizations has access, your Anthropic account team is the contact for getting it.